A product manager's note-taking app can have two copies running in Zoom, and the engineer behind it, Lucia, wants one copy to notice when the other links up and to read whatever the other sends.

The Zoom Apps SDK offers two communication events for this, described in the zoom-apps-sdk skill of the partner-built Zoom plugin. `onConnect` fires when another app instance connects. `onMessage` fires when a message is received from a connected instance, and the handler reads its data by passing `event.payload` to `JSON.parse`.

```javascript
zoomSdk.addEventListener('onConnect', (event) => {
  console.log('Other instance connected');
});

zoomSdk.addEventListener('onMessage', (event) => {
  const data = JSON.parse(event.payload);
});
```

Lucia puts `'onConnect'` and `'onMessage'` in the `capabilities` array and adds the listeners once `zoomSdk.config()` has succeeded, as the SDK requires for its events.